**How does Anthropic picture a portfolio manager actually using Claude?**

The front-office chapter on portfolio management and deals in Anthropic's guide "The AI Investment Firm" casts Claude as a chief of staff for the book or the portfolio. It has two kinds of users in mind: portfolio managers, and the deal partners who lead transactions at private-markets firms. In that role Claude does three broad things. It ranks the morning's news by exposure, it answers questions about positions and portfolio companies, and it runs scenarios in the analyst's model. The purpose, as the guide states it, is that sizing and pricing decisions are based on the team's own numbers.